**Cancelling or archiving a dream in TypeScript**

Cancelling a dream and archiving a dream are separate operations in the beta Dreams resource, each a POST to a subpath of the dream: /v1/dreams/{dream_id}/cancel for the first and /v1/dreams/{dream_id}/archive for the second. Whichever is sent, the caller gets back a `BetaDream`. With the Anthropic TypeScript SDK, the methods to call are `cancel` and `archive` on `client.beta.dreams`.

```ts
// POST /v1/dreams/{dream_id}/cancel
client.beta.dreams.cancel(dreamID, { ...params })
// POST /v1/dreams/{dream_id}/archive
client.beta.dreams.archive(dreamID, { ...params })
```